**Q: Invited to a sheet made with Claude Sheets. On my phone, no way to ask Claude about it. Where's the button?**

Claude Mobile doesn't have that button for sheets, so open the sheet in a browser. There you'll find "Start chat" at the top of the sheet. Click it to ask Claude to work on the sheet with you. After you've started a chat, the same button is labeled "Chat."

People invited to a doc made with Claude Docs use the same control: "Start chat" sits at the top of the doc and changes to "Chat" once a conversation exists.